**Should I add key administrators and key users in the KMS wizard?**

*I always tick my admin role and a few key users when I create KMS keys. Same routine for the CMEK key for Claude Platform on AWS?*

Not for this key. When creating the AWS KMS key for customer-managed encryption keys (CMEK) on Claude Platform on AWS, leave key administrators empty, leave key users empty, and enter nothing under **Other AWS accounts**. The key policy you write beforehand covers both needs: it gives your AWS account full administrative control of the key, and it grants the service principal `aws-external-anthropic.amazonaws.com` the access it requires. At the **Edit key policy** step, click **Edit** and overwrite the entire policy with yours. Click **Next**, then **Finish** on the review step.